**Every session in one org has empty tags. Did nobody tag anything?**

*Other orgs show values; this one is `{}` across the board.*

Possibly, but `{}` has more than one meaning. In the Claude Enterprise Compliance API, a remote session with no tags shows `{}`, and so can a session whose organization isn't eligible for tags, one stored under a customer-managed encryption key, or one that sits in a project. Those are examples, not a complete list.

To check for project membership, read `claude_project_id` from the list endpoint, `GET /v1/compliance/apps/sessions/remote`. The messages endpoint can't answer that question, because `claude_project_id` is always `null` in the transcript response.